**What does an MCP subscription acknowledgment look like on the wire, and which part lists what the server accepted?**

The accepted types sit in `params.notifications`. In the Model Context Protocol (MCP) 2026-07-28 specification, a server acknowledging a `subscriptions/listen` subscription sends a message like this:

```json
{
  "jsonrpc": "2.0",
  "method": "notifications/subscriptions/acknowledged",
  "params": {
    "_meta": {
      "io.modelcontextprotocol/subscriptionId": "listen-1"
    },
    "notifications": {
      "toolsListChanged": true,
      "resourceSubscriptions": ["file:///project/config.json"]
    }
  }
}
```

For subscription `listen-1`, this server agreed to honor tool list changes (`toolsListChanged`) and updates to `file:///project/config.json` (`resourceSubscriptions`). A requested type that the server does not support is omitted from the `notifications` object. This message MUST be the first one the server sends with that subscription ID.